Why did the bill climb and the behavior shift after one small prompt edit? A founder whose travel-planning agents message each other directly is asking exactly that, since nobody programmed the new behavior.

Anthropic's "Building Effective AI Agents" guide, in its chapter on common architecture patterns, names this as the key challenge of collaborative multi-agent systems, in which agents coordinate as peers without central control. The challenge has two parts: communication complexity and the unpredictability of emergent behavior. Frequent communication between agents leads to increased computational costs and complexity, which matches the founder's rising bill. Multi-agent systems also have emergent behaviors, ones that arise without specific programming, and small changes can unpredictably affect how agents behave. On the guide's account, both of the founder's symptoms are fundamental challenges of the collaborative design.